**Finance wants a dollar figure per agent run. Is there a cost field on the session, or do I multiply tokens by prices myself?**

Claude Managed Agents (beta) tracks a cost figure for you. Inside the session's `usage` object, `list_cost` holds everything the session has consumed so far, priced at public list rates:

```json
"list_cost": {
  "amount": "187",
  "currency": "USD"
}
```

Convert it before it goes into a report. The `amount` is a string containing a whole number of cents, which makes the example above $1.87. The `currency` field carries the currency code. Because the value is cumulative, it grows as the session does more work, so fetch the session after it goes idle to get the latest total.